**Porting a Python Session Monitor from SSE to Managed Agents Webhooks**

A service that watches Claude Managed Agents sessions over a server-sent events (SSE) stream can receive webhooks instead: signed POSTs from Anthropic to an HTTPS endpoint. The port changes four things.

**Names.** Webhook `data.type` values and SSE event types are separate namespaces.

| SSE event type | Webhook `data.type` |
|---|---|
| `session.status_idle` | `session.status_idled` |
| `span.outcome_evaluation_end` | `session.outcome_evaluation_ended` |

Define new constants for the webhook handler and leave the SSE ones out of it.

**Content.** The webhook body is thin on purpose, holding the event type and resource IDs. It has no `stop_reason`, no `outcome_evaluations` and no credential secrets, so the handler fetches:

```python
event = client.beta.webhooks.unwrap(
    request.get_data(as_text=True),
    headers=dict(request.headers),
)
data = event.data
match data.type:
    case "session.status_idled":
        session = client.beta.sessions.retrieve(data.session_id)
        notify_user(session)
```

This Flask fragment uses the Anthropic Python SDK, and `notify_user` is application code. The retrieved session still lacks a `stop_reason` field. To learn why the agent stopped, list the session's events and read `stop_reason` on the latest `session.status_idle` event.

**Sequence.** Logic that advances a state machine on each arrival needs rewriting, because webhooks carry no ordering guarantee. The idle notification may precede `session.outcome_evaluation_ended`, and a resource's `.deleted` may precede its `.archived`. Take state from what you fetch.

**Completeness.** Once an event's final delivery attempt fails, it is dropped without being queued, and nothing reports the loss. Webhooks are not a durable log. A monitor that must observe every transition also needs a reconciliation step that lists or fetches the resources.